**I'm new to exporting telemetry from the Claude API. How does a destination know which of our workspaces it's supposed to cover?**

A telemetry destination is an OpenTelemetry destination registered for your organization, and its coverage is described by the `TelemetryDestinationWorkspaces` type. That type states which of the organization's workspaces the destination covers, and it takes one of three forms:

```
TelemetryDestinationWorkspaces = TelemetryDestinationWorkspacesAll
  or TelemetryDestinationWorkspacesInclude
  or TelemetryDestinationWorkspacesExclude
```

The `include` and `exclude` forms each come with a workspace list, which is read and edited through its own endpoints. When you look at a destination and want to know its scope, check which of the three variants it uses.